**Troubleshooting: keep-tail compaction request rejected in a conversation that uses tools**

**Context.** An application on the Claude API uses keep-tail compaction (beta, header `compact-2026-09-04`) with a supported model such as Claude Opus 5.6. It divides its history at a cut point, sends the earlier messages with `"compaction": {"type": "summarize"}`, and keeps the later ones word for word.

**Symptom.** The API rejects the compaction request.

**Cause to check.** Look at the last message sent. If it is an `assistant` turn containing a tool call whose result has not yet appeared, the API refuses the request. This happens when the cut falls between a tool call and its result.

**Why the API does not adjust the cut.** The cut exists only in application code. No request parameter selects the turns to keep, so choosing a valid position is the developer's job.

**A way the cut can slip.** A common Python split is:

```python
split = -2 * KEEP_TURNS
older, recent = history[:split], history[split:]
```

Here `history` is the message list and `KEEP_TURNS` is the count of turns to retain. The arithmetic assumes each turn is exactly one `user` message and one `assistant` reply. With `KEEP_TURNS = 2`, the cut lands four messages from the end and `recent` opens with a `user` message. In a history with tool calls, check where that position falls before using it.

**Fix.** Move the cut to a place where no tool call is left open, so that every call and its result are either both in `older` or both in `recent`.

**After the fix.** Build the next request with the returned compaction block at the front, the kept messages after it, and the new `user` message last.